Stage plays are full of quotation marks and line breaks, and a developer building a script-feedback tool for a community theater keeps tripping over them. His `curl` calls to the Claude API need a JSON body written by hand, and pasting a scene into that body breaks it again and again.

The `ant` CLI, the command-line tool for the Claude API, removes the hand-written JSON. It builds the request body from typed flags, or from YAML supplied on stdin. A request made with flags looks like this:

```bash
ant messages create \
  --model claude-opus-5-6 \
  --max-tokens 1024 \
  --message '{role: user, content: "Give notes on a two-person opening scene"}'
```

For the scenes themselves, `ant` has an `@path` reference, which inlines the contents of a file into a string field of the request. The scene can stay in its own file on disk and does not need to be pasted into JSON.